**Q: For a second cluster, do I ask for a fresh tunnel ID and domain, or reuse what our existing Claude Enterprise MCP tunnel has?**

Reuse them. When you add an install of a tunnel that already exists, its Helm `values.yaml` carries the same tunnel ID, the same domain, and the same routes as the earlier install. You also add a `gateway.replicaCount` (2 by default) that keeps all installs at three tunnel clients at most.

Where you write the file matters too. If the existing install is staying, create the new `values.yaml` in a new directory, so that the existing install keeps its own files.